**A migration script that starts by wiping the link**

The draft script for a museum audio-guide builder does three things per museum: cut the existing connection, create a fresh profile, and email a new signup link. Its purpose is to get museums that pay for Claude through their own Claude organization off an outdated permission.

Linked billing, the Claude Platform beta behind that arrangement, calls for less. Moving a customer off the deprecated scope `org:billing_attribution` uses "approve again": the museum goes through the same approval as when it first linked, with its existing user profile, and nobody unlinks it first. The request now asks for:

```text
billing:attribution offline_access
```

The script's first two actions should be deleted. Beforehand, the app needs `billing:attribution` and **Offline access** turned on in its **Permissions** tab in the Claude Console, plus a default workspace, where requests with a customer's own access token run.